A Claude chat that gets a new name or a different model has had its metadata changed, and the Claude Compliance API logs that in its activity feed at `GET /v1/compliance/activities`. The entry identifies the conversation in `claude_chat_id`. If the chat belongs to a project, the project's tagged ID, such as "claude_proj_01HX...", can appear in `claude_project_id`, a field that may be absent or null. An optional `acted_through` value can indicate software that acted for the actor. Such metadata updates carry the type `claude_chat_updated`.